**If I attach my Google Cloud KMS key to the Claude Platform workspace we've used for months, all the old data moves under my key, right?**

No. With customer-managed encryption keys (CMEK) on Claude Platform, existing data stays under Anthropic's key. For that reason the ideal workspace for CMEK is a new one. Whether it's new or old, the workspace must be one that retains data. The same prerequisite holds on Claude Models on Google Cloud (Anthropic managed), which follows the Claude Platform items.

Claude Enterprise has a different item to check in advance: some features turn off or change with CMEK, so find out which ones before you set up the key.